Guests at a hostel chain write in Portuguese, Korean, Polish and dozens of other languages. The budget proposal on the developer's desk lists one chat assistant per language, each with its own translated scripts, and it covers only six languages before the money runs out.

One customer support chatbot built with Claude on Claude Platform replaces that plan. Claude's multilingual capabilities allow it to engage in conversations in over 200 languages, without separate chatbots and without extensive translation processes for each supported language. Anthropic lists scalable multilingual support as a reason to choose Claude over other large language models for support chat.

The developer therefore builds a single Claude chatbot for check-in times, luggage storage and room questions, and serves guests in all their languages through it.